**What Claude Tag does at a spend limit**

Claude Tag declines work that would exceed a spend limit, the cap on how much of the organization's usage balance it can draw each billing period. It doesn't silently truncate the work. A user blocked by a limit can request more usage from their admin in Slack. The notification that the admin receives names whether the usage balance or the limit caused the block.